**Q: We run an AI agent in a sandbox for each customer, and honestly I don't trust everything that executes in there. If it goes haywire or leaks a secret, how do I stop it from running up charges for everyone else?**

Give that code the customer's own credential. In Linked billing, part of the Claude Platform OAuth beta, every customer you link comes with an OAuth access token that can bill only that one customer. It is meant for cases where code you don't fully control calls Claude for a single customer, such as an agent's sandbox or a single-tenant deployment. A bug in that code, or a leak of the token, can then put charges only on the customer the token belongs to.